**What learners build in AI Fluency for Scientists (beta)**

AI Fluency for Scientists (beta), a Claude Academy course, has learners build three things. The first is a workspace where Claude already knows their research, so they stop explaining it. The second is an agent that finds the new papers in their field and reports to them every week. The third is a five-task benchmark that shows whether a new model is better at their own work.